**The life of a one-time code in Linked billing**

One way to understand Linked billing, the Claude Platform OAuth feature (in beta, and possibly unsuitable for production use) that bills a customer's own Claude organization for usage in your product, is to follow a single value from start to finish.

**Before it exists.** Someone at the customer's company clicks the Link your Claude organization button. The browser passes that click to your back end, which answers with a redirect to Claude's approval page at `auth.claude.com`.

**Its creation.** The person signs in and approves your OAuth app, your product's registration with Anthropic. This requires the Admin or Billing role in the customer's organization. After approval, `auth.claude.com` redirects the browser back with the one-time code.

**Its journey.** The browser acts as a courier and delivers the code to your back end. It does not perform the exchange.

**Its redemption.** Your back end sends the code to `auth.claude.com` and receives the connection ID and OAuth tokens in return. To authenticate requests to that host, the back end can present a token from your identity provider through Workload Identity Federation, and any OpenID Connect issuer is acceptable. In OAuth terms, this whole pattern is the authorization code flow with PKCE.

**What outlasts it.** The durable result is the connection, the tie between the customer's Claude organization and your app. It remains until either the customer or you end it. The customer approves a single time, not once per request, and after the exchange Anthropic can bill their organization for requests your back end makes for them.